Moda's listing in the Claude marketplace makes a claim about adoption: it says the design product is "Trusted by thousands of teams, from small businesses to large enterprises." The listing then turns to how teams keep their designs in order, naming three features for organizing work in Moda: team templates, sharing and permissions, and realtime collaboration.